**Q: I've got a session running in Claude Managed Agents. I went looking in the Java SDK for some "send message" method on the session. How do I actually say something to the agent?**

You send an event. In Managed Agents, a user message reaches a session through the session's events service, which the Java SDK places under the beta namespace. Build a user message event containing your text, add it to `EventSendParams`, and send it with the session ID:

```java
import com.anthropic.models.beta.sessions.events.BetaManagedAgentsUserMessageEventParams;
import com.anthropic.models.beta.sessions.events.EventSendParams;

client.beta().sessions().events().send(session.id(), EventSendParams.builder()
    .addEvent(BetaManagedAgentsUserMessageEventParams.builder()
        .addTextContent("Review the auth module")
        .build())
    .build());
```

`addTextContent` holds the message text, and `addEvent` attaches the event to the request. The `session` variable is the object returned by `client.beta().sessions().create(...)`.